**Beta stage of an MCP extension**

Beta is one of the three lifecycle stages of a Model Context Protocol (MCP) extension, alongside Experimental and Stable. An extension enters Beta through an Extensions Track SEP (a SEP is one of MCP's numbered proposals). While it is in Beta, any protocol change remains allowed, although breaking changes are expected to be rare. Implementers are welcome to put a Beta extension to real use, and breaking changes are documented.